**How do I use the same Claude Code output style in every repo?**

*I like Concise and I'm tired of selecting it again in each new project. Can I set it once?*

Put the `outputStyle` field in `~/.claude/settings.json`, and that style becomes your default across projects:

```json
{
  "outputStyle": "Concise"
}
```

You had to repeat the choice because the `/output-style` command and the menus save to `.claude/settings.local.json`, at the local project level. Keep precedence in mind: a project's own settings files win over the value in `~/.claude/settings.json`. If one repository shows a different output style from your default, check whether its settings files set `outputStyle`.